The disclosure for Claude for Financial Advisors defines Anthropic's role in offering the plugin: it is a technology provider only. According to the disclosure, Anthropic is not acting as, or holding itself out as, an investment adviser, broker-dealer, bank, lender, fiduciary, insurance intermediary, payment services provider or other regulated financial services provider.